A product analyst wanted to hear how companies other than Anthropic were building with Claude, and asked which outside speakers appeared at Anthropic's second San Francisco day.

The agenda for Code with Claude: Extended San Francisco, on May 7, 2026, included several. Caitlin Colgrove of Hex was listed for "Do agents dream of data models?" and Martin DeVido of AutonCorp for "Claude and Sol the trophy tomato." Yikai Zhu and Ajay Arasanipalai of Descript were scheduled for "Evals for subjective, stateful agents," and Nicolai Ouporov of Fleet AI for "Claude & the self-driving company." The session "Building AI-native: What three founders bet on and what they'd change" brought together Varun Anand of Clay, Madhav Jha of Emergent, Shain Noor of CFO Silvia (ProCap Financial) and Lauren Reeder of Sequoia Capital.